**Running a long-lived agent on the Claude Messages API. Is there something built in for reclaiming space from old reasoning?**

The feature is called thinking block clearing, and it frees the space that earlier thinking occupies.

A thinking block is the part of a response that holds Claude's reasoning, as a summary or no text plus a signature, which is an encrypted copy of the full thinking. When you continue a conversation, you send these blocks back. The ones from earlier turns stay in the conversation and count as input, so an agent with many turns accumulates them.

Use thinking block clearing for this job. The blocks that you send yourself should go back unchanged, even empty ones, and they are required when you return tool results.